# How to prepare a self-hosted Managed Agents server for its first risk detection check

Risk detection is a feature of self-hosted Claude Managed Agents servers. Every day, Claude reviews your agents' sessions and flags risky behavior such as data exfiltration, credential misuse, prompt injection and sandbox escape. Some servers can't run it, so confirm that it is available for yours before you begin.

1. **Set up sign-in for the console.** A self-hosted server comes with a console of its own, and you configure sign-in for it. Anthropic's guide to using the console on your server explains how to set up sign-in and who sees what.
2. **Connect a mail server.** You do this once. Afterward, risk detection can email you when a daily check finds new high-risk sessions or pauses an agent.
3. **Choose agents.** Turning risk detection on for all agents means that agents you create later are reviewed automatically.
4. **Run a check.** To avoid waiting for the daily check, click **Run check** in the console on your server.
5. **Read the findings.** Each one shows what the agent did, the evidence and a recommended fix. Review medium-risk sessions too, in which the agent tried something risky but was blocked.

Leave automatic pause off until you have read what risk detection flags for your agents, because a pause stops an agent's running sessions.

Checks have a cost and move data. Reviews are calls to Claude Haiku 5.5 through your inference provider, billed to your organization, and a check sends the provider the content of each reviewed session, including any credential that appears in a tool result.